**Printing CA fingerprints for an MCP tunnel audit in Claude Enterprise. How do I make sure I'm looking at the right install each time?**

Identify the install the way its deployment method does. On Helm, use that install's own name and its own cluster context. On Docker Compose, use that install's own deployment directory.

Repeat this for every install of the tunnel, including stopped ones and any that share a cluster or host. For example, with two Helm installs in one cluster, print the certificate authority (CA) fingerprint once under each install's name. An added host uses its first host's CA. When the list is complete, compare it with **Certificates** on the tunnel's page in **Organization settings > Tunnels**.